**Finding history edits before a move to Claude Fable 5.2**

Applications that assemble their own `messages` array sometimes alter the system prompt, tools, or earlier turns mid-conversation. On Claude Fable 5.2, returning thinking blocks after such an edit fails the prefix check and gets a 400 error by default. To locate these edits in advance, run a test session in which mismatched blocks are dropped, and record `input_transformations`. Each `prefix_binding_mismatch` entry there needs a fix. The session uses this setting:

```text
prefix_mismatch_behavior: "drop_block"
```

It sits under `thinking.block_binding` and requires the beta value `thinking-binding-controls-2026-08-01` in the `anthropic-beta` header.